`BetaPackagesType` and `BetaManagedAgentsBashToolConfigParamsType` are v12 names in the Claude API C# SDK. In v13 (API version `2026-10-21`) these two beta enums still exist under different names:

| v12 | v13 |
| --- | --- |
| `BetaPackagesType` | `Anthropic.Models.Beta.Environments.Type` |
| `BetaManagedAgentsBashToolConfigParamsType` | `Anthropic.Models.Beta.Agents.Type` |

Both belong to optional properties. Only `required` one-value properties turn into constants in v13, while an optional one, for example `BetaManagedAgentsGlobToolConfigParams.Type`, keeps an enum.